Deciding which household a name refers to stays with the main Claude session and the advisor it is talking to, not with the subagent that pulls platform data. If a read comes back `IDENTITY MISMATCH`, three steps follow: the candidates are presented, the advisor confirms the right one, and the read is sent out again. The subagent kept out of that decision is `claude-for-financial-advisors:source-extract`, as used by the alts-brief skill in Anthropic's Claude for Financial Advisors plugin.